Turning text into vectors (embeddings) is the first job in the Claude Cookbook's February 2024 Python notebook on retrieval-augmented generation with Claude and Pinecone, and Voyage AI's `voyage-2` model does it. A list of strings goes in, and the vectors come back on the result's `embeddings` attribute, with index 0 matching the first string. The work is done by the `embed` method of a client built with `voyageai.Client` and a Voyage API key:

```python
vo = voyageai.Client(api_key=VOYAGE_API_KEY)
result = vo.embed(texts, model="voyage-2", input_type="document")
first_vector = result.embeddings[0]
```